**Can a self-hosted Managed Agents email setting read `Ops Team <ops@example.com>`?**

No. The words `Ops Team` are a display name, and email addresses in the settings of a self-hosted Claude Managed Agents server can't have one. Enter `ops@example.com` alone, following the pattern `local@domain`. Otherwise a message containing `must be one plain email address` turns up in the server log and in the output of the `check-mail` command. After the correction, a server restart is needed.